Not every block seen in a Claude Messages API stream ends up in the final `content` once a request turns on Resumable Messages, which is a beta feature. For a block that is left out, two usual steps are dropped: parsing its tool input and awaiting its thinking signature. The marker that identifies such a block is `incomplete: true`, found on the block's `content_block_stop` event.